The dedicated implementation team is part of what Claude for Financial Services customers receive when getting started. This team does two things. It helps the customer connect the data sources that are most relevant to its workflows, and it provides training on how to get the most value from those integrations with financial data providers.